**Jentic: API Search Inside Claude**

Jentic is a plugin listed in the Claude marketplace at claude.com/marketplace/plugins/jentic. Its purpose is API discovery: it lets a user search more than 10,000 APIs without leaving Claude. An API, or application programming interface, is the means by which one program calls a service that another program offers. The listing's tagline reads "Search 10,000+ APIs and get the one you need."

The listing starts from a description of the usual process. Finding the right API, it says, normally means a dozen tabs, a few directories, and an afternoon spent reading docs. Jentic claims to reduce that work to one question.

That question is asked in plain language. The user describes what they are building, and Jentic returns the APIs that fit the description. The results come with three kinds of detail:

- **Endpoints**, the addresses at which an API accepts calls.
- **Auth**, the way a caller proves who it is to the API.
- **Rate limits**, the caps on how many requests a caller may make in a given period.

Inside Claude, Jentic's functions are exposed as three tools. Their names are `search_apis`, `load_execution_info`, and `execute`.